**Onboarding step dies with a 400 on an old list version. Just swap in the new ID?**

*Claude API. Anthropic retired the eligibility list version we matched this customer against. Can I paste in the newest `elst_` ID and resend?*

Redo the match first. The `elst_` ID in a zero data retention (ZDR) mark names the version of Anthropic's eligibility list that you matched the end customer against, and companies get added and removed between versions. A retired version's ID returns `400` on `POST /v1/user_profiles/{id}`. Check the customer against the newest version, and if they're on it, set `efs_edc_20261119` in `policy_attestations` to:

```json
{"type": "list", "eligibility_list_id": "elst_..."}
```

Use the newest version's ID there, and send the `platform-efs-attestation-2026-11-05` beta. A `400` can also mean a missing beta header or no access to the list, so rule those out too.